**Proxy details that live only in the repository**

At an energy company, each repository's Claude Code settings carry the office proxy address and a certificate path, and the machines themselves have neither. Jonas runs those machines as Claude Code self-hosted runners (public beta on Team and Enterprise plans) and is updating them before February 16, 2027.

After auto mode's checks move to the server, auto mode can't use connection settings that come only from a repository's Claude Code settings. Jonas sets the ones he trusts on the runner too, knowing that they then apply to every repository. Proxy or certificate variables, such as `HTTPS_PROXY` or `NODE_EXTRA_CA_CERTS`, go into the runner's environment variables. Trusted Amazon Bedrock or Google Cloud settings also need to be set on the runner.

He doesn't set a gateway address (`ANTHROPIC_BASE_URL`) on the runner, because the runner overwrites it.